**How old thinking blocks are charged in multi-turn Claude API conversations**

*The thinking summaries in my chat history are tiny, so resending them to the Claude API should cost almost nothing, right?*

The summary's size isn't what gets counted. A thinking block, the part of a response that carries Claude's reasoning, is billed as input tokens when it comes from an earlier turn and remains in the context. Its length for billing is that of the complete thinking, however short the summary you see. If a turn used 3,000 thinking tokens and its block is retained, those 3,000 tokens count as input on the following turn. Retention varies by model, so check which earlier blocks your model keeps. Any block that the API strips or drops carries no charge.